Dmitri runs continuous integration for his company. Before letting an unattended agent push branches, he wants to know whether it could slip in a new automation job that executes before any human has looked at it.

The Sentry autofix quickstart, a Claude Managed Agents project in the anthropics/claude-quickstarts repository, addresses this in its host server, the program that opens pull requests for the agent through the `open_pull_request` custom tool. The host refuses any branch that changes anything under `.github/`.

The reason is timing. A workflow file added on a pushed branch can run in GitHub Actions before anyone reviews it, so reviewing the pull request would come too late. The refusal covers the whole `.github/` directory, not just workflow files. The quickstart's setup also says to leave the fine-grained GitHub token's Workflows permission off.